"Galileo" is the name that Yusuke Kaji, Rakuten's General Manager of AI for Business, gives to power users of Claude Managed Agents who contribute across domains far beyond a single specialty or discipline. His example was product manager Shoko Sakamoto. By herself, she used agents to build FinOps (cloud financial operations) pipelines across multiple public clouds, with dashboards and customized views for stakeholders. She also set up ambient agents with observability skills, which tracked anomalies in her products and notified her when something came up.